# Porting a Linked billing integration between SDK languages

A team that moves its Linked billing code (Claude Platform OAuth, beta) from one language to another meets a few differences. The setup compared here is a back end that refreshes a customer's OAuth access token and an agent whose Anthropic SDK reads that token from a credentials file in a sandbox.

**Rereading before expiry.** The SDK reads the credentials file again in the last 2 minutes before the token's `expires_at`. Java uses a shorter window, the last 30 seconds.

**Recovering from a `401`.** The earlier access token starts getting a `401` within a few minutes of a refresh. A client can respond by rereading the file and sending the request with the new token. In TypeScript and C#, the SDK on its own doesn't rescue that request: it fails, your code sends it once more, and the next request carries the new token.

**Hold fields.** A connection is the record that ties the customer's Claude organization to one of your user profiles. The refresh pattern marks it as on hold when its refresh token might have been used. The field names vary:

| Language | Flag | Reason |
| --- | --- | --- |
| Python | `on_hold` | `hold_reason` |
| TypeScript, Java, PHP | `onHold` | `holdReason` |
| C#, Go | `OnHold` | `HoldReason` |

Whatever the spelling, the rule is identical. When a suspension ends, clear the flag only if the reason is `invalid_grant`.

**What carries over unchanged.** An SDK client that receives the customer's access token when it is built sends only that token. This holds even if `ANTHROPIC_API_KEY` is set in the process.